**Someone told me complaints about Notability Learn's content dropped by nearly half as Notability moved to newer Claude models. Is that right?**

Roughly, yes. Since the early releases of Notability Learn, the AI study layer in the Notability note-taking app, user reports of problem content have fallen from 33 per 10,000 questions to roughly 18. That is a drop of about 45%, and it came as Notability upgraded to newer Claude models. Matt Todd, Senior Engineer at Notability, called the figure "a good keystone indicator that user experience is improving with each new model." Todd also named user reports via thumbs up/down buttons as the team's most important metric when evaluating a new model.